**If I leave a Workspace's rate limits blank in the Claude Console, that Workspace is unlimited, correct?**

No, the Organization limits continue to apply. For every request, Anthropic evaluates all the rate limiters that are applicable, at the Workspace level and at the Organization level. A Workspace with unset limits is therefore still bound by the limits of the Claude Console organization it belongs to. Setting Workspace limits doesn't switch off the Organization check either, since both levels are always evaluated. Workspace limits are set on the Rate limits page at platform.claude.com/usage/limits.